Jonas administers his company's identity provider and is deciding how long the tokens for a nightly batch job should remain valid. He needs to know what the company's Anthropic organization will accept.

The `anthropic_federation_issuer` data source in the public-beta Anthropic Terraform provider reports this as `max_jwt_lifetime_seconds`. The number is the maximum allowed spread from `iat` (the token's issued-at claim) to `exp` (its expiry claim) for assertions from that issuer. It ranges from 1 to 176400 seconds, which is up to 49 hours.

```hcl
data "anthropic_federation_issuer" "batch" {
  federation_issuer_id = var.federation_issuer_id
}

output "max_lifetime" {
  value = data.anthropic_federation_issuer.batch.max_jwt_lifetime_seconds
}
```

Jonas should keep the gap between the two claims within this value. Assertions must carry both `iat` and `exp`, and a missing `iat` is rejected, so a token with only an expiry time will not pass.